GitHub Actions is one of the options for running Claude Code automatically, and the place it executes is your CI pipeline. It is best for two kinds of work. The first is tasks tied to repository events, such as a pull request being opened. The second is cron schedules that should live alongside your workflow config. Claude Code's other recurring options run in the cloud, on your machine, or in an open CLI session.